An advisor model, in a multi-model topology for a Claude-powered app, supplies guidance to the executor that carries out the task. It pays only when the executor is genuinely weak, which means below the tier of the lead model. The benefit also has a floor, so it does not continue down to executors of any weakness whatever. An eval-driven cost-reduction search lists this case among the few exceptions that deserve a task-shape preflight.